Before tidying the workspace settings, an administrator at a book publisher asks a developer: "If I remove a geography from our allowed list, the manuscript-editing agents we already have keep working, right?" One of those agents on Claude Managed Agents has sessions that stay open for days, with this `model`:

```json
{"id": "claude-opus-5-6", "inference_geo": "global"}
```

The answer is no. `inference_geo` pins where an agent's model requests are served, and pins are never grandfathered, because workspaces rely on them for compliance. If the workspace's `allowed_inference_geos` narrows so that `"global"` is no longer allowed, new sessions can't be created from this agent, and sessions already running refuse further turns.

The developer should list which agents carry the affected pin and give them an allowed value first. Open sessions need separate planning, since a pin is fixed for a session's lifetime and can't be changed midway.